**Keeping Cowork alive when Claude Desktop uses claude.ai and Claude Code uses a gateway**

*Our setup is mixed: Claude Code goes through a Claude apps gateway, but Claude Desktop still signs in to claude.ai. I'm restricting providers in `managed-settings.json`. How do I keep Cowork working?*

Add `"anthropic"` to the `allowedProviders` list. With that key set, Claude Desktop's Cowork sessions must match the list, and a Desktop signed in to claude.ai needs this entry:

```json
{
  "allowedProviders": ["gateway", "anthropic"]
}
```

The key sits beside your login keys, `forceLoginMethod` and `forceLoginGatewayUrl`. There is a trade-off to weigh first: `"anthropic"` also allows Claude Code sessions that connect directly to Anthropic, so the list no longer confines Claude Code to your gateway.